Two colleagues want a brief on the same company for different reasons. One is a sell-side analyst building an investment view, and the other sits on an internal strategy team weighing an acquisition. A single generic profile would suit neither.

The Tearsheets skill in the S&P Global Plugin, which produces one-to-two page Word documents from S&P Capital IQ data, supports four audience types, each optimized for a different use case according to its README. Equity Research gives an investment thesis snapshot for buy-side and sell-side analysts. Investment Banking / M&A gives a company profile in transaction context. Corporate Development gives an acquisition target profile for internal strategic teams. Sales / Business Development gives client meeting prep for commercial teams. The analyst would ask for an Equity Research tearsheet and the strategist for a Corporate Development one. The skill requires an S&P Global LLM-ready API subscription.